After a merger, Deepak is moving a Google Cloud project from the acquired company's Claude organization to his own. A colleague switched off the old organization's key and bucket settings an hour ago, yet Deepak's attempt to switch them on comes back with HTTP 409.

He is calling the Claude API beta endpoint Update Google-Managed Project Data Controls, `POST /v1/organizations/providers/google/projects/{project_number}/data_controls`, which has two ownership rules. The organization must have proved that it owns the Google Cloud project, and only one organization at a time can have controls turned on for a project.

When another organization has data controls turned on for the project, or turned them off recently, the endpoint returns `gcp_project_controlled_by_another_organization` with status 409. The recent switch-off explains his error. The message says how long to wait, so Deepak reads it, checks that his own organization has proved ownership of the project, and retries once that time has passed.